**When to choose a Meeting SDK bot**

A Zoom Meeting SDK bot is what the Zoom plugin's RTMS example recommends, in place of an RTMS (Real-Time Media Streams) bot, for interactive bots, recording and moderation. The example in Anthropic's knowledge-work-plugins repository lists four reasons to pick it: you need to interact with the meeting through chat or reactions, you need local recording control, you want to be visible in the participant list, or you are processing your own meetings.